The founder of a young consultancy employs account managers, developers and a delivery team, and he can't work out which of Anthropic's products belongs with which group. He wants to see how a comparable firm divided them up.

Elli Rader, Chief Revenue Officer of the 30-person engineering firm Blank Metal, laid out a three-way split in an Anthropic customer Q&A. Claude Cowork is the primary tool, where the team handles client-facing deliverables, internal workflows and daily tasks. Claude Code is, in her words, "where our developers live": she said every engineer is fully committed to it and that it powers around 90% of the work across internal projects and client builds. The API is the third piece, and it is what gets deployed for client implementations.

Mapped onto his own firm, that pattern puts everyday knowledge work in Cowork, engineering in Claude Code and client deployments on the API.